**Q: I assumed every timestamp from a run goes into the measurement document when converting to ASM. Correct?**

Only the measurement time does. The field classification guide of the instrument-data-to-allotrope skill, in the Bio-Research plugin of anthropics/knowledge-work-plugins, spreads timestamps across several Allotrope Simple Model (ASM) locations by type. Measurement time goes in `measurement-document` as `measurement-time`. Run start and run end both go in `analysis-sequence-document`, as `analysis-sequence-start-time` and `analysis-sequence-end-time`. Data export time belongs in `data-system-document`, the document for software and file information, and the guide marks it as a custom field there. An export containing all four kinds of timestamp therefore fills three different documents.